# Memo to a new teammate: making our ticket tagger think less

Welcome aboard. Your first task is to cut cost and latency in the job that tags support tickets through the Claude API. You will be tempted to send `thinking: {"type": "disabled"}` everywhere. Please don't, because several models answer it with a 400 `invalid_request_error`.

If the model has thinking always on, your lever is effort. Leave `thinking` out of the request and turn the level down:

```json
{"output_config": {"effort": "low"}}
```

You won't need extra work to keep thinking text out of the tagger's output, since always-on models omit that text by default.

Claude Mythos Preview is one of these always-on models. It refuses `"disabled"` too, and dropping the field puts it in adaptive mode. It has one distinction: no other always-on model accepts extended thinking, which it takes as `"enabled"` with `budget_tokens`.

Claude Sonnet 5.5 is a different case. It rejects `"disabled"` but offers its own way to skip thinking before the reply:

```json
{"thinking": {"type": "between_tools"}, "output_config": {"effort": "high"}}
```

With this value Claude Sonnet 5.5 does no up-front thinking, and the brief updates it writes between tool calls arrive as thinking blocks. Effort must be `high` or lower.

That ceiling applies more broadly. Some models limit effort whenever thinking is turned off with `"disabled"` or `"between_tools"`, and asking them for `xhigh` or `max` returns:

```text
output_config.effort 'xhigh' is not supported when thinking is disabled on this model. Use effort 'high' or below, or enable thinking.
```

If a hard ticket category needs `xhigh`, omit `thinking` or send `{"type": "adaptive"}`. Sending `"enabled"` fails on those models.